**Q: What's the difference between being "eligible" for Enterprise Frontier Safeguards and having it on? I thought they were the same thing.**

Eligibility is what approval gives you, and it switches nothing on. When Anthropic approves your application for Enterprise Frontier Safeguards (EFS), which is in beta, your company is allowed to proceed, but EFS stays off until two more things happen:

1. Your company accepts the terms.
2. Your company sets up a workspace.

Both are required. A company that has accepted the terms but hasn't set up a workspace doesn't have EFS running yet, and neither does one that holds only an approval. This describes companies that apply through the Verification Portal: those on Claude Platform, Claude Platform on AWS, or Claude Models on Google Cloud (Anthropic managed).